**Q: Where do I put the standing instructions, like "you are a support agent", when I call the Claude API?**

Those instructions are the system prompt, which gives Claude context and instructions such as a particular goal or role. It goes in the top-level `system` parameter, beside `messages` in the request body. The parameter is optional and takes either a string or an array of text blocks. This excerpt shows the string form:

```json
{
  "system": "You are a support agent for a bicycle shop.",
  "messages": [{"role": "user", "content": "Hello, Claude"}]
}
```

The beta token counting endpoint, `POST /v1/messages/count_tokens`, accepts the same top-level `system` parameter, so you can send your system prompt there along with the messages and `model`.